**Our agent's `make_file` tool got half a JSON object from Claude. Should we silently drop the call and move on?**

In most cases, no. Fine-grained tool streaming, enabled per tool on the Claude API with `eager_input_streaming: true`, sends tool input without server-side buffering or validation, so the assembled string can be invalid or incomplete JSON. You cannot run the tool on such input. Tell Claude about the failure by returning a `tool_result` content block for that call with `is_error` set to `true`.

One case works differently. A strict tool call can have its content block stay open with the input cut short. That call gets no error result, and you leave it out of your next request.